After a department reorganization, Stefan, a university IT administrator, is asked why a new group of staff can see a set of Claude artifacts. He searched the artifacts' own sharing updates and found no change that explains it.

Folder events have their own activity types in the Compliance API feed. Changes people make to a folder's sharing are recorded as `role_assignment_granted` and `role_assignment_revoked` activities on the folder. Moves are recorded as `claude_artifact_moved` and `claude_artifact_folder_moved`. These matter because people can have access to an artifact through a folder it is in or a folder above that one.

```
GET /v1/compliance/activities?activity_types[]=role_assignment_granted&activity_types[]=role_assignment_revoked&activity_types[]=claude_artifact_moved&activity_types[]=claude_artifact_folder_moved
```

Stefan reads these alongside `claude_artifact_sharing_updated`, whose `audience` covers only an artifact's own sharing, and keeps paging until `has_more` is `false`.